Rosa runs a commercial cleaning company, and inquiries pile up in HubSpot, her customer database, faster than she can return them. She wants to know each morning who deserves a call.

Anthropic's small-business plugin, in the GitHub repository anthropics/knowledge-work-plugins, includes a skill for this: lead-triage, version 0.1.1. It scores inbound HubSpot leads by engagement signals, company fit and urgency markers. It then ranks the leads worth a call today and gives talking points for each, drafts the follow-ups, and proposes calendar times.

Rosa can start it by saying "prioritize my leads." The skill tells Claude never to send or book without the owner's approval, so the drafts and time slots wait for her. In Claude Code, the plugin installs with:

```bash
claude plugin marketplace add anthropics/knowledge-work-plugins
claude plugin install small-business@knowledge-work-plugins
```